Two microbiologists at the same institute compare notes after moving from the standalone Claude Science app into Claude. Lucas wonders whether he must select something before each conversation for his approved research to be recognized. Wen suspects she does, since her admin gave her more than one kind of approval.

Both belong to an organization approved for the Life Sciences Verification Program (LSVP), whose access carries over to Claude Science in Claude. The number of assigned use cases decides the answer. Lucas's admin assigned him one approved use case, so it applies in Claude chats. Wen has two, and High-risk use cases count toward that total, so she chooses a use case for each chat. Anyone unsure what they have been assigned should ask their admin. On Enterprise, access also follows the custom roles the program is assigned to.